Pooled budgets in Claude, which give a group one shared monthly amount, count each request twice: once against the member's own limit and once against the pool. Two conditions can therefore stop a member. One is that the member's own limit runs out. The other is that every pooled budget the member can use has been used up. Either condition is enough by itself.